A help desk tool shows agents a recap of each long customer chat. The developer wants to display the recap that Claude produces and is tempted to tidy its wording before sending it back in later requests.

With on-demand compaction, a beta Claude API feature that summarizes a conversation on request (header `compact-2026-09-04`), the response holds exactly one block:

```json
{
  "type": "compaction",
  "content": "Summary of the conversation: ...",
  "signature": "EuYBCkQY..."
}
```

The `content` field is the summary in readable text, so the tool can show it to agents. The `signature` field accompanies it. Whatever the interface displays, the copy that goes back to the API in future requests must match what was returned, with the text unedited and the signature included. The tidying step should therefore never touch the stored block.